A Slack administrator at a university gets an alert from her own script announcing that the entire Slack estate was disconnected from Claude. Only one old department workspace was. The script had treated any ID starting with "E" as an Enterprise Grid organization.

The event comes from the Compliance API feed, `GET /v1/compliance/activities`. The `slack_workspace_claim_revoked` activity (`SlackWorkspaceClaimRevoked` object) records that a Slack workspace or Enterprise Grid organization was disconnected from the organization for Claude in Slack. Its required `slack_team_id` holds either a Slack team id or an Enterprise Grid org id.

The `scope` field tells which: `workspace` means one Slack workspace, and `enterprise_grid` means every workspace in a Slack Enterprise Grid organization. The value's prefix must never be used for this, because legacy workspaces exist with E-prefixed team ids. Since `scope` is optional and nullable, her script should also handle its absence.